For a medical device the route is a Q-Submission, and for a drug it is a Pre-IND meeting. These are the two forms of the FDA Pre-Submission meeting, a step that has to take place before a clinical study goes ahead, according to the list headed "REQUIRED before proceeding with clinical study" in the clinical-trial-protocol-skill. That skill generates preliminary protocols and is part of the anthropics/life-sciences GitHub repository.